Where is the agreement kept? A developer of a bookkeeping copilot for florists has been asked to find it, because the company wants to offer shops no-retention handling. The copilot runs on Claude Models on Google Cloud (Anthropic managed), and someone recalls accepting similar terms earlier.

The terms for offering zero data retention (ZDR) to end customers are in Anthropic's Verification Portal. The developer proceeds in this order:

1. Because ZDR terms were accepted earlier, ask the account team whether new ones must be accepted.
2. Open the portal from the Claude Console. That route applies to organizations on Claude Models on Google Cloud (Anthropic managed) or Claude Platform on AWS.
3. Look under **Platform Zero Data Retention terms** (https://portal.anthropic.com/programs/platform-terms) for terms that cover end customers' traffic.

Since this is a cloud platform, the company also contacts its account team before accepting, because access might need setting up.